**Telling which start method hit a policy check failure**

A Claude Code notification starting with `Remote Control failed`, or a conversation line starting with `Remote Control disconnected`, followed by `couldn't verify your organization's policy — check your network connection and try again`, comes from auto-connect as the session starts. Remote Control, the link to claude.ai/code and the Claude mobile app, stays off for that session afterward. If you instead see `Couldn't verify your organization's policy for remote control.` with next steps after it, the same problem was reported by `/remote-control` or `claude remote-control`.